`organization_id` follows a different rule on each target of the Anthropic Terraform provider (beta), where the `platform` argument picks a cloud offering:

- On the Claude API, it is mandatory.
- With `platform = "aws"` (Claude Platform on AWS), it is refused.
- With `platform = "google_cloud"` (Claude Models on Google Cloud, Anthropic managed), it is also refused.
- With `platform = "bedrock"` (Claude Managed Agents on Amazon Bedrock), it is left out.